`CLAUDE_CODE_AUTO_MODE_SERVER` is the variable that lets a Claude Code user opt out of a default introduced in version 2.1.282. In that release, auto mode changed to use the server-side classifier by default when two conditions hold: the connection goes directly to the Anthropic API, and telemetry is off. The opt-out is set like this:

```bash
CLAUDE_CODE_AUTO_MODE_SERVER=0
```